**Access to self-hosted Claude Managed Agents**

Self-hosted Claude Managed Agents was available by request at its launch on November 12, 2026. An interested organization contacted its Anthropic account team to ask for access. The offering let that organization operate the entire Managed Agents service, not only self-hosted sandboxes, on its own infrastructure, where agents, sessions, and session history were also stored.